**Q: I've just started building a browser video app on Zoom with Claude's help. Is there somewhere Claude can look up the SDK's events, and how do I listen for one?**

Yes. The Zoom plugin, a partner-built Claude plugin in Anthropic's knowledge-work-plugins GitHub repository, carries an events reference for the Zoom Video SDK for Web inside its video-sdk skill. Among the groups it covers are command channel, live stream, far end camera control, subsession and whiteboard events. Every one of them is registered the same way: you pass the event's name and a handler function to `client.on`, and you remove the handler with `client.off`.

```javascript
// Register
client.on('event-name', (payload) => { /* handle */ });

// Unregister
client.off('event-name', handler);
```